**Which two keys does a restored backup need?**

*Restored self-hosted Claude Managed Agents from a backup taken before a key rotation. Log: `sealed under a different encryption key`. I have both keys but don't know which goes where.*

Assign them like this, then start the old server again:

| Variable | Value for a restore |
|---|---|
| `CMA_STORE__CREDENTIALS_ENCRYPTION_KEY` | Your newest encryption key |
| `CMA_STORE__CREDENTIALS_ENCRYPTION_KEYS_RETIRING` | The key that the server had when you took the backup |

On Kubernetes, both variables belong in the `cma-server-keys` Secret. On Docker Compose, they go in the old `.env`.

The second row applies to restores. A redeploy of the old release uses the new release's retiring value instead, if it has one.